A monthly review of Claude Enterprise spending caps needs every current member listed with the limit that applies, the level it was resolved from and the amount spent so far in the period. All of that comes from one endpoint of the Spend Limits API, `GET /v1/organizations/spend_limits/effective`, where the resolving level is in the `source` field. Read access is enough for the review: an Enterprise Admin API key scoped to `read:spend_limits` can call it, and can call `GET /v1/organizations/spend_limits/{spend_limit_id}` too.